An empty folder and a vague plan are all Tomasz has. He is a junior developer at a bike-share company who wants a C# console program in which Claude answers questions using tools from a separate server, and he doesn't know which libraries to install.

This is a Model Context Protocol (MCP) client, meaning a program that connects to an MCP server and makes its tools available to a model. For the C# version, which needs .NET 10.0 or higher, he creates a console project and adds four packages:

```bash
dotnet new console -n QuickstartClient
cd QuickstartClient
dotnet add package ModelContextProtocol
dotnet add package Anthropic
dotnet add package Microsoft.Extensions.Hosting
dotnet add package Microsoft.Extensions.AI
```

The first two commands make the project and move into its folder. The remaining four add the required dependencies: `ModelContextProtocol`, `Anthropic`, `Microsoft.Extensions.Hosting` and `Microsoft.Extensions.AI`. His code then goes in `Program.cs`.